**Where stored credentials are offered**

Before committing to a design, the lead engineer of a freight-tracking product needs to know one thing. Her company buys its cloud services through AWS, a partner company uses Google Cloud, and she wants an agent that reuses each shipper's saved logins on either one.

The feature is vaults in Claude Managed Agents, which let a developer register a user's third-party credentials once and reference them by ID at session creation. Vaults are in beta on three platforms:

- Claude API
- Claude Platform on AWS
- Claude Models on Google Cloud (Anthropic managed)

Both companies' clouds appear on that list, each with beta status. The beta header is `managed-agents-2026-04-01`. In the Python SDK the calls sit under the beta namespace, for example `client.beta.vaults.create` and `client.beta.vaults.credentials.create`.